**Q: Claude Code's `/status` shows HIPAA. Does that prove we're on the unified HIPAA configuration?**

No. The `HIPAA` value on the `Organization configuration` line confirms local sessions only, and it looks the same under the earlier (local mode) configuration and the unified one. To tell them apart, have an Owner of your Claude Enterprise organization open **Organization settings > Data and privacy** and look below the **HIPAA configuration** row. If a **Unified HIPAA configuration** row appears there with a check mark and no button, the unified configuration is applied. The distinction matters because Claude Code cloud sessions, cloud scheduled tasks, and Remote Control can be turned on under the unified configuration but aren't available under the earlier one.